**Incident review (illustrative): an overload, an orphaned job and a stalled agent**

*System.* A Python agent on `claude-opus-5-6` runs builds through async tools on the Claude Messages API. Each build call gets a `tool_result` with `status: "running"` at once, and the outcome follows in a later result.

*What happened.* A short API overload outlasted the SDK's default of 2 retries, and the loop exited with a build in progress. The saved conversation still showed `running` for that call. This is allowed, because the API never requires a call to end. When the conversation was resumed, however, Claude waited for a result that no process was going to send. A first patch wrote a `failed` result on exit, and builds kept running afterward. A `failed` result tells Claude that the call has ended and has no effect on the work.

*Changes, modeled on Anthropic's example Python loop.*

- The client now retries a failed request up to 10 times, so that a short overload doesn't end the loop while a call is running. The retries can still run out.
- A `finally` block covers every exit, including a failed request or an error during a wait. It adds to `messages` any final results that were ready but unsent.
- For each call still running, the same block stops the build in application code and records a `failed` result in `messages`.

*Exception.* A call can be left as `running` when the application is still able to send its real outcome later. Otherwise it should be ended.